Files have started showing up in cloud storage after a few trial calls, and the developer of a warehouse inventory chatbot marks the storage task finished. The files prove less than he assumes.

With the beta Enterprise Frontier Safeguards (EFS) on Claude Models on Google Cloud (Anthropic managed), a workspace has two storage settings: **Sealed Safety Data storage** and **Safety Case and Transcript storage**. Both point at the same Google Cloud Storage bucket. The objects that arrive after test requests are Sealed Safety Data. They don't show that Transcripts arrive, and they don't show that Safety Cases, which his team must review, arrive either.

A separate check covers the other setting. He selects the workspace on the Claude Console's Workspaces page and confirms that **Cases, transcripts** under **Data retention** shows the bucket.